Until the key is available again or the batch expires: that is how long requests are retried for you while the key management service holding a Claude Platform workspace's customer-managed key (CMEK) is unreachable. The CMEK is the key you keep in AWS KMS, Google Cloud KMS, or Azure Key Vault. This built-in retry belongs to the Message Batches API. The Messages API instead returns a 503 error coded `cmek_key_unreachable`, which you can retry yourself.